**How to find enforcement actions that no webhook will announce**

An enforcement action is a restriction or ban that Anthropic opens on a Claude API user profile. Organization webhooks (beta) define a `user_profile.enforcement_action_opened` event for this, though Anthropic doesn't send it because delivery isn't live. The event also never covers an action that opened before Anthropic turned on event delivery for your organization, or before you registered your endpoint. Such actions still show on the profile, so you find them by listing profiles.

1. **Inspect the `anthropic-beta` header.** If it contains `user-profiles-2026-09-04` or an earlier user profiles beta, take that value out. While it's present, the `enforcement_status[]` list filter returns a `400`, and responses lack `enforcement_status` and `enforcement_actions`.

2. **List profiles with both filter values.** Pass `enforcement_status[]=restricted` and `enforcement_status[]=banned`. A profile is `banned` while a ban is open and `restricted` while any other action is open. A profile with no open action is `unrestricted`.

3. **Page to the real end.** A response can hold fewer profiles than `limit`, or even none, while more remain. Stop only when `next_page` is `null`.

4. **Record each profile's status.** Should `enforcement_status` ever hold a value outside the three above, handle the profile as `restricted`.

As an example of step 3, a backfill might receive a full page, then an empty page whose `next_page` is set, then a page with two banned profiles and `next_page` equal to `null`. A job that quit at the empty page would miss both bans.